**Q: I assumed that on Claude Platform on AWS, adding system instructions partway through a conversation only works for plain Messages API calls. Are Managed Agents sessions left out?**

They're included. Claude Platform on AWS offers mid-conversation system messages in both the Messages API and Managed Agents, and the supported model list is identical for the two. Claude Opus 5.6, for example, works with either.

What differs is how you send the instruction. In the Messages API, you append a message with `role` `"system"` to `messages` where the instruction should begin to apply. In Managed Agents, you send a `system.message` event, which applies to that turn and all later turns. The agent's own `system` field cannot change during a session.